Withholding the Claude API key from one Ruby request used to take `extra_headers: {"x-api-key" => nil}`. Under API version `2026-10-21` that line leaves the key in place, because the Ruby SDK sends it as a bearer value in another header. A one-off key should not be placed in `"x-api-key"` either. For removal and for substitution alike, the entry to change is `"authorization"`.

```ruby
# Before
extra_headers: {"x-api-key" => nil}

# After
extra_headers: {"authorization" => nil}

# A different key for one request
extra_headers: {"authorization" => "Bearer #{other_key}"}
```